**Q: Our pipeline drafts with Claude Haiku 5.5 and finishes with Claude Mythos 5.2. Can both pick up a paused response, and on which platforms?**

Both can. Resumable Messages (beta, header `resumption-2026-10-08`) supports one identical set of models on the Messages API across four platforms: the Claude API, Claude Models on Google Cloud (Anthropic managed), Claude Models on Google Cloud (Google managed), and Microsoft Foundry (hosted on Anthropic).

| Family | Versions |
| --- | --- |
| Claude Opus | 5.6, 5.5, 5, 4.8 |
| Claude Sonnet | 5.6, 5.5, 5 |
| Claude Haiku | 5.5 |
| Claude Fable | 5.2, 5.1, 5 |
| Claude Mythos | 5.2, 5.1, 5 |

Other platforms have shorter lists. Microsoft Foundry (hosted on Azure), for example, supports Claude Haiku 5.5 but no Claude Mythos model.